**One Claude support chatbot per language?**

*We're expanding into Spain, Germany and Korea. I figured that means building three more copies of our Claude customer support bot, one per language. Is there a shortcut?*

You can skip the copies, because one customer support chatbot built with Claude can serve customers in many languages. Multilingual support is available on every Claude model and is always on in the Messages API. If customers choose their language at runtime, insert that choice into the system prompt instead of leaving Claude to infer it. With the Python SDK:

```python
import anthropic

client = anthropic.Anthropic()
language = "Korean"

message = client.messages.create(
    model="claude-opus-5-6",
    max_tokens=1024,
    system=f"Always respond in {language}, regardless of the language the user writes in.",
    messages=[{"role": "user", "content": "How do I reset my password?"}],
)
```

Anthropic's Customer support agent guide covers building the chatbot itself.